**Setting reference: `mcp.max_result_bytes`**

This value determines how much of a tool result a self-hosted Claude Managed Agents server stores after an agent calls a tool on a Model Context Protocol (MCP) server. It belongs to the MCP server settings. The server stores up to 8 MiB, and an operator who wants it to store less lowers the value. Storage is distinct from what the model reads: long results are shortened, so the model might read only part of what the server stored.